`promptfooconfig.yaml` is the file that orchestrates the Promptfoo evaluation for the classification guide in Anthropic's claude-cookbooks repository. It defines the prompts, the providers (the LLMs that Promptfoo connects to), the tests, a transform function and the path of the output file. An initialized copy already exists in the `evaluation` directory, so the following command does not need to be run for this example:

```
npx promptfoo@latest init
```